**Preparing an HTTP client for Claude for Government usage reports**

Responses can need nearly a minute, so a client that fetches usage or estimated cost should wait 60 seconds or more before timing out. It also has to send two headers: `x-api-key`, holding the admin API key, and `anthropic-beta`, required on all requests for as long as the beta lasts.

```http
x-api-key: <your-admin-api-key>
anthropic-beta: analytics-usage-cost-2026-08-24
```

With those headers, `GET https://<claude-for-government-host>/gateway-api/v1/organizations/analytics/usage?starting_at=2026-10-31T00:00:00Z&ending_at=2026-11-07T00:00:00Z&group_by[]=model` yields per-model token usage from the Claude for Government Analytics API.